Closing out an item in `TASKS.md` involves more than ticking its box. After locating the item, Claude is told to switch `[ ]` to `[x]`, strike the text through as `~~task~~`, record the date of completion, and relocate the line under the Done heading. A user triggers this by saying "finished X" or "done with X". The procedure is set out in the task-management skill, part of Anthropic's productivity plugin.